Only uploads get screened at a landscape design firm, so its developer switched prompt checking off in the Claude settings. The connection test now times out, and she wonders whether the prompt time limit can even be edited in this state.

It can. In Inference hooks, which let a Claude Enterprise organization's AI security server allow or deny what members send, **Prompt verdict timeout (ms)** stays editable while **Check prompts and tool calls** is off. Two things still rely on it: **Test connection**, which sends a synthetic test prompt, and the recovery checks that run after the circuit breaker trips.

She enters a value her server can reliably meet and clicks **Save changes**. That edit leaves uploads alone, because file checks (beta) have a separate setting, **File verdict timeout (ms)**.